The natural error message, meaning the error a tool produces on its own, is what to send back when a call in a concurrently executed batch fails because its prerequisite had not completed. On the Claude API, place that message in a `tool_result` block, set `is_error: true`, and match it to the call with `tool_use_id`. Claude, on `claude-opus-5-6` and the other models supporting parallel tool use, will reissue the call on the next turn.